**No HTML, same design: native Claude buttons**

Mobile and desktop apps that can't use the HTML and CSS still follow the web button's specification for Claude Platform OAuth, a Beta Service that might not be suitable for production. The colors and sizes carry over, including the 40-pixel height and 20 by 20 pixel logo at 14-pixel text. On a resize, the dimensions scale together with the font size, while the border and focus outline stay fixed. The artwork for such a button comes from `claude-logo.svg`, whose viewBox is `0 0 24 24` and whose fill is `#D97757`.